Emptying the tool list for one Claude Managed Agents session can be refused even when the request never mentions skills. An omitted `skills` field is inherited, so an agent that has skills passes them to the session, and they count just as skills supplied in the override would. Session creation returns 400 when `agent_with_overrides` clears `tools` while any skills remain in effect. Clearing `skills` as well (`"skills": []`, which is always allowed) leaves the effective list empty and removes this conflict. The rule exists because skills can't work without the `read` tool.